**Repeating the same block in a dozen roles**

Beatriz keeps a checklist for her retailer's Claude Enterprise organization: each time she creates a custom role, she blocks a connector's delete tool, which is already blocked for the whole company. Meanwhile the merchandising team complains that a tool she granted still asks for approval.

Both issues trace to the organization-wide connector tool policy under Organization settings > Connectors. That policy is the ceiling over role grants. A tool blocked there is blocked for everyone regardless of role, so the per-role blocks are unnecessary.

The ceiling also caps approval levels. A role can grant a tool that the policy sets to "Needs approval," but the stricter setting wins and members see it capped at "Needs approval." For merchandising to be able to set "Always allow," the organization-wide policy for that tool must first be raised to "Always allow."